What is on the other end of the link: an individual's Claude account or a whole Claude organization? In Claude Platform OAuth, a beta service, the answer tells you which record you have. An organization tied to one of your user profiles (your records for customers) makes a customer's connection. An individual's Claude account tied to your app makes a sign-in connection, and its access token can't bill anyone.